**Looking up an archived project tag key**

An archived project tag key can still be read through the Claude beta API. Calling `GET /v1/organizations/apps/project_tag_keys/{project_tag_key_id}` retrieves the key in either state, archived or not; the endpoint is called Get Project Tag Key. For a view across the organization rather than of one key, `GET /v1/organizations/apps/project_tag_keys` returns the organization's tag keys ordered from newest to oldest, under the name List Project Tag Keys.